Some plant-care guides saved by a gardening app end mid-paragraph. The developer had been joining the live text fragments from Claude Managed Agents and writing the result to the database.

Those fragments are event deltas (beta, header `managed-agents-2026-04-01`), and they exist for display. They are best-effort, and deltas can be shed under load. The guarantee is narrow: concatenating a preview's deltas in arrival order, keyed by `(event_id, index)`, yields a prefix of `content[index].text` in the buffered event. A prefix may be the whole text or only its beginning.

The fix is to save from the buffered `agent.message`, the complete event emitted once the model request finishes, which is always the authoritative record. The app can keep drawing `event_delta` text on screen while the gardener waits. When the `agent.message` with the matching `id` arrives, it discards the preview, renders that message's content and stores it.